**Q: I assumed images in a deployment's opening message always have to be base64 blobs. Is that how the Anthropic Terraform provider reports them?**

A: No, base64 is only one of three possibilities. The Anthropic Terraform provider's `anthropic_beta_deployment` data source describes an image in an initial user message under `initial_events.user_message.content.image.source`, and that attribute has three kinds of source. The `base64` kind carries `data` (the encoded image) and `media_type` (its MIME type). The `file` kind carries `file_id`, the ID of a previously uploaded file. The `url` kind carries `url`, the URL of the image to fetch. All of these attributes are read-only in the data source.